**I'm new to debugging Claude Code mods. One of my installed mods seems to be refusing Claude Code's settings request, and the log says `refused to the engine`. What's the exact routine for finding which one?**

Turn off one mod, asking your administrator for any that your organization deployed, and then do this:

1. Start the session from your shell with the command below, followed by the flags the session originally started with. Use a new log path each time.

```bash
claude --debug-file ./settings-read-2.log
```

2. Search that file for `refused to the engine`.
3. If the line is still there, turn off the next mod and repeat. If it's gone, the last mod you turned off refused the request, so keep it off.

Use this routine when the logged reason isn't in your own mod's code.